**When the usual domain steps don't apply to a scheduled task**

Most users widen the network reach of a Claude Code cloud scheduled task by adding domains to its cloud environment, with the default allowlist available alongside them. For some organizations, both that allowlist and those steps are out of play, and a dedicated network access procedure replaces them. Changes made through it are picked up by runs that begin a new session. This holds for organizations with the unified HIPAA configuration applied. Cloud scheduled tasks in Claude Code are a research preview feature.